**Padded size versus resized size**

The padded size of an image in the Claude API is its resized size extended on the bottom and right to the next multiple of 28 pixels. Claude applies this padding to every image. A picture processed at 924x1307, for example, is padded to 924x1316. Because the added pixels sit away from the top-left origin, no coordinate moves. Scaling returned points back to an original uses the resized size, 924x1307 here, and never the padded one. Developers should leave the padding to Claude and not add any themselves.